Jonas, a backend developer at a small travel company, left a terminal open on a spare Mac that was executing his first Claude Code cloud session. Later he finds the shell prompt back and assumes the process crashed. The log says:

```text
[runner:exit] account workload drained — exiting
```

Nothing crashed. Jonas is using a Claude Code self-hosted environment, a public beta for Team and Enterprise plans in which runner processes execute cloud sessions on the organization's own infrastructure. A runner exits by design once it is no longer running any session, and this line records that exit.

To serve another session, he starts `claude self-hosted-runner` again with the same options. One exception applies: if the runner had nothing left because the session failed to start, he should fix that cause before starting it. In production, an orchestrator handles restarts.